The `settings.json` warning banner was added to Claude Code in VS Code with version 2.1.94, released April 7, 2026. It appeared when `settings.json` files failed to parse. The banner's purpose was to let users know that their permission rules were not being applied.